**A successful command, but the scope vanished**

No error appeared, yet the returned credential shows `scope` as `null`. In self-hosted Claude Managed Agents this can happen because certain `ant` releases silently lose `scope` when `auth` arrives on standard input. Delete that credential; do the same whenever a scope or tenant you sent is absent from the response. Then run `ant beta:vaults:credentials create` again, supplying the object as `--auth '{type: wag, mcp_server_url: "https://mcp.example.com/tickets", scope: "tickets:read"}'`. The result is a new `wag` credential for workload authorization grants (beta), whose response gets the same check.